About 14% fewer output tokens, fewer steps, and better results on almost all offline evaluations were what one customer found when it swapped in a newer model and left every prompt as it was. The baseline in that comparison was Sonnet 5. The newer model was Claude Sonnet 5.5, and the evals belonged to Slackbot, according to the testimonial that Anthropic publishes on its Claude Platform page.